A home-made meter sits in the admin panel of a garden-center stocking assistant. It totals the input tokens of every call to `claude-haiku-5-5` and labels the result "allowance used." The developer wonders whether that label is accurate.

It is not, if the allowance is a task budget, the beta Claude API feature (header `task-budgets-2026-03-13`) that gives Claude an advisory token countdown. Budget spend is generated tokens plus content Claude has not seen before, whereas transmitted input repeats old messages.

In Anthropic's three-request example, payloads of roughly 20, 7,800 and 13,000 tokens add up to about 20,820 sent. The budget counted 5,000 + 6,800 + 7,200 = 19,000. The prompt-cached input on requests 2 and 3 was larger still.

The true countdown cannot be read back, since only the model sees it and `usage` has no `task_budget` information. Feeding the meter's total into `remaining` while resending full history would under-report the budget.